Kill a self-hosted Claude Managed Agents worker mid-session and the session's memory files stay on your filesystem, whereas a normal teardown has the worker remove them. Those files are only a working copy; the memory store and its version history remain hosted by Anthropic. If sessions share a filesystem, you must set the permissions and isolation between them. The copy lives under `/mnt/memory/`, placed there by `EnvironmentWorker` (Python, TypeScript, Go) and not by the `ant` CLI worker. Self-hosted memory stores are unavailable on Claude Platform on AWS and Claude Models on Google Cloud (Anthropic managed).